Raise effort first, and change to a more capable model only when the output remains inadequate: that order holds in Claude even for people whose default isn't Opus. Effort is the setting that tells the chosen model how hard to work. Certain plans and organizations put their users on a different default, Claude Sonnet, and Anthropic's advice to those users is to start with Sonnet and adjust from there in the same sequence.